The content-strategy skill is part of Anthropic's Small Business plugin, published in the GitHub repository anthropics/knowledge-work-plugins. Among its reference files is a worked example titled "Example: Retail boutique — 18 months of data". In it, the owner of a sample vintage clothing boutique asks "What should I push this month?" The skill works from the shop's sales history to produce a content brief, a written plan of which products to promote, which to hold steady and which to reposition or pause.